**A new hire can't sign in: which log text to look for**

A new employee reports that calls to your self-hosted Claude Managed Agents server are refused, so ask which status code came back. With `403`, the groups in their identity provider token may match nothing in the issuer entry's `roles` list, and in that case the log contains `token holds no role`. With `401`, the token itself didn't pass one of the server's checks. Find the line containing `oidc token`, which gives the reason for the failure.